An IMO hopeful has divided his proof into two cases. The first took a paragraph, and the second has resisted for pages. He is deciding whether to keep pushing.

Step 5b of the math-olympiad skill (`anthropics/claude-plugins-official`) advises stepping back first. When one case proves easily and the other resists, the skill says to ask, before grinding through the hard case, whether there is a route that makes the split disappear. Its reason is that the hard case's own hypothesis often implies something strong about an intermediate object that has not been examined yet. That implication can be used directly in place of the original chain of argument. The skill adds that this also helps when presenting the result, because the split-free proof is both shorter and more general.